`content-creation` is a skill in the marketing plugin that Anthropic publishes in its GitHub repository anthropics/knowledge-work-plugins. Its file is marketing/skills/content-creation/SKILL.md. The skill supplies guidelines and frameworks for creating effective marketing content across channels, and it covers six content types: blog posts, social media, email newsletters, landing pages, press releases and case studies. The plugin that contains it is designed primarily for Cowork, Anthropic's agentic desktop application, and also works in Claude Code.